`UnmarshalJSON` and `param.SetJSON` together rebuild Anthropic Go SDK parameters from raw JSON without losing values. The first call fills the struct's fields so that your code can read them, and the second attaches the raw JSON. The bytes might come from a database, middleware or a previous Claude API request. `param.SetJSON` needs SDK v1.20.0 or later and the import `github.com/anthropics/anthropic-sdk-go/v2/packages/param`. With the JSON in `b`:

```go
var params anthropic.MessageNewParams
if err := params.UnmarshalJSON(b); err != nil {
	panic(err)
}
param.SetJSON(b, &params)
```